**Who can manage Claude Tag memory**

Claude Tag channel memory, the notes Claude keeps for a Slack channel, is open to everyone in that channel. Any member can save, read and correct entries by talking to Claude directly in the channel. An Owner in the Claude organization has another route as well: an Owner can view, edit or delete the memory files of a workspace and of its channels.